**Q: Standard seats are free on the Claude Team plan for scientists, so what does a Premium seat actually get my heaviest users?**

More room to work. A Premium seat on the Claude Team plan for scientists adds five times more usage and higher limits for long-running analyses. It costs $15 per user per month, or $180 per user per year with annual billing, during the 12 months of discounted pricing. The feature set isn't what you pay for, since every seat already includes everything in Claude Team, such as Claude Science, Claude Code and Claude Cowork. Premium suits the group members who need more usage or who run long analyses.